**Q: Writing type definitions for the Claude Messages API. Fields for the text editor create and string-replace results?**

Both are content types of the `text_editor_code_execution_tool_result` block. The `text_editor_code_execution_create_result` object has one field besides `type`: the boolean `is_file_update`.

The `text_editor_code_execution_str_replace_result` object has five fields besides `type`, all optional and nullable. `lines` is an array of strings, while `new_lines`, `new_start`, `old_lines` and `old_start` are numbers. Note that `new_lines` and `old_lines` are numeric despite their names; only `lines` holds strings.

```json
{
  "type": "text_editor_code_execution_str_replace_result",
  "lines": ["updated text"],
  "new_lines": 1,
  "new_start": 3,
  "old_lines": 1,
  "old_start": 3
}
```